Dividing character length by four was the shortcut a genealogy app's developer used to guess how big each family-history narrative would be once it reached Claude. The result was only ever a guess.

A token is the unit in which a model measures its input, and the accurate way to get that number on Claude Platform is the Claude API's token counting endpoint, `POST /v1/messages/count_tokens`. Counts are model-specific, so the request has to name the same model ID that will later handle inference. If the narratives go to `claude-opus-5-6`, the count uses that ID too. With the Anthropic Python SDK:

```python
from anthropic import Anthropic

client = Anthropic()
narrative = "Margaret emigrated from Cork and settled near the docks."
resp = client.messages.count_tokens(
    model="claude-opus-5-6",
    messages=[{"role": "user", "content": narrative}],
)
print(resp.input_tokens)
```

If the app later switches models, the ID in this call changes with it.